**Q: What changes for Safety Cases API keys once a parent organization is in the picture?**

Two things matter for Console Admin API keys on Claude Platform, where the Safety Cases API is in beta.

The first is reach. A key sees only the Safety Cases of the organization that it belongs to, and sitting under a parent organization doesn't extend it to sibling organizations.

The second is the moment of joining. Keys that you created before your organization joined the parent organization lose access, and their requests return 403. The fix is for an organization admin to create another Console Admin API key and put it in place of the old one. Delete the old key if you don't need it for anything else.